Modernizing in place is an option that Anthropic's "How to prepare for AI-driven code modernization projects" describes for an uplift, a same-stack version bump such as C++11 to C++20. The work happens on the live codebase while development continues. Transform modernizations (cross-stack rewrites) and reimagine modernizations instead build the target alongside the existing system and cut over once complete. According to the guide, in-place work is the usual choice when the system cannot be down, or when the codebase changes so quickly that a separate modernized copy is difficult to keep up to date.